**Comparison: three specialist skills in TikTok Ads Optimizer - Automations.app**

The Claude marketplace on claude.com lists TikTok Ads Optimizer - Automations.app as a plugin with 11 read-only agent skills. Its summary covers auditing TikTok Ads campaigns, diagnosing Pixel and Events API, planning Spark Ads and creative tests, and reviewing Smart+, budgets, targeting and catalog performance. Three of the skills correspond closely to particular parts of that summary.

| Skill | Main action | What it examines |
|---|---|---|
| `tiktok-ads-conversion-qa` | Diagnoses | Browser/server conversion events, deduplication, attribution, Pixel/Events API discrepancies |
| `tiktok-ads-creative-retention` | Reviews, interprets and drafts | Vertical TikTok ads and video retention |
| `tiktok-ads-catalog-commerce` | Audits | TikTok web/app Catalog Ads and eligible TikTok Shop campaigns |

The conversion QA skill concerns measurement. It deals with conversion events from both the browser and the server, and with cases where the Pixel and the Events API disagree, which matches the summary's promise to diagnose those two.

The creative retention skill concerns the video. Of the three, it is the one whose description includes drafting: after reviewing vertical ads and interpreting retention, it writes hook, proof and CTA (call to action) variants that can be tested. This relates to the creative tests named in the summary.

The catalog and commerce skill concerns particular campaign types. It handles Catalog Ads for web and app alongside TikTok Shop campaigns that are eligible, and the listing specifies that it audits them without conflating their workflows. Catalog performance in the summary is the area it addresses.